# Acting, recommending and escalating in StockPilot's reorder-policy skill

The `reorder-policy` skill belongs to StockPilot, the example inventory agent in Anthropic's `anthropics/cwc-workshops` repository. According to the `description` in its YAML frontmatter, it covers how to decide whether and how much to reorder a SKU (product item), and it should be loaded for reorder recommendations, purchase orders (POs) or "should we restock" questions. The skill treats acting, recommending and escalating differently.

| Outcome | Condition | What Claude is told to produce |
|---|---|---|
| Act | Claude places the order | A JSON line appended to `/mnt/user/sinks/purchase_orders.jsonl` |
| Recommend | No side effect was requested | A structured `ReorderDecision`, returned |
| Escalate | A forecast was obtained and `confidence < 0.6` | An escalation in `/mnt/user/sinks/outbox.jsonl`, with no automatic PO |

A placed order records `sku`, `supplier_id`, `qty`, `expedite` and `reason`. A recommendation has no `reason` field and carries `reorder`, `confidence` and `notes` as well:

```json
{"sku": "...", "reorder": true, "qty": 700, "supplier_id": "SUP-03", "expedite": true, "confidence": 0.85, "notes": "..."}
```

Escalation comes from the skill's confidence guard. Claude writes the message with the escalation template of the notify-templates skill and includes the forecast's `flags`. Its final answer then gives the recommended quantity, says that human review is required, and explains why.

The guard applies only when a forecast exists, and a forecast is conditional. The forecasting skill provides `forecast_qty`, `confidence` and `flags` only if the task looks more than 14 days ahead or mentions a promo or season. A third skill, supplier-selection, is where the policy points for the chosen supplier, whose lead time becomes `lead_time_days`.